**Q: What goes into a status update during a live incident with claude-tag-oncall? Will Claude estimate when we'll recover?**

Claude never offers its own guess at recovery time or cause. The `incident-sitrep` skill uses only facts from people in the channel or from Claude's own fresh read.

It runs in the incident channel while the incident is live, on ask or on a schedule. It finds the previous sitrep (situation report), reads the channel and findings since then, re-reads the key signal, and posts a numbered one-screen sitrep. That post contains a status line, a two-sentence TL;DR, impact with peak and now, what happened since the last sitrep, work in progress with owners, needs, the next update, one chart and links.